**Default model on Pro and Team Standard plans in Claude Code**

The Pro and Team Standard plans received a new default model in Claude Code 2.1.280, released on September 22, 2026. Their default had been Sonnet, and the release switched it to Opus. The change brought these two plans in line with Max, Team Premium and Enterprise, where Opus was already the default. The same version added Claude Opus 5.5 (`claude-opus-5-5`) as the default Opus model.